Supported inference providers for risk detection, which flags risky sessions in self-hosted Claude Managed Agents, number four:

| Provider | Extra step |
| --- | --- |
| Claude API | None listed |
| Amazon Bedrock | None listed |
| Claude Models on Google Cloud (Google managed) | Allow `publishers/anthropic/models/claude-haiku-5-5:structured_outputs` in the `constraints/vertexai.allowedPartnerModelFeatures` organization policy |
| Microsoft Foundry | Map the model ID if your deployment's name differs from it |

The Foundry step is conditional: it applies only when the deployment name and the model ID are different.